Moving an app between minor or major versions of the Zoom Video SDK for iOS calls for an audit of deprecated APIs, drawn from the iOS reference. An upgrade also calls for a second look at two areas of project setup: the framework embedding settings, and the Swift/ObjC bridge through which Swift and Objective-C code work together. Both checks are advised in the compatibility notes of the iOS versioning reference that ships with the video-sdk skill of the Zoom plugin for Claude, found in the GitHub repository anthropics/knowledge-work-plugins.